A `synthetic_marker` message, one generated by the endpoint rather than sent by either party, can signal withheld history on the Compliance API's GET `/v1/compliance/apps/sessions/local/{local_session_id}/messages`. It is emitted when earlier turns that a request re-sent as history cannot be dated against the child organization's data-retention period and are therefore withheld. This case occurs only for organizations with a finite retention period. The request's new user input after its last assistant turn is not affected.